**Right now I download donation spreadsheets every week and flip between dashboards to answer my director's questions. What would the Fundraise Up plugin for Claude change about that?**

According to Fundraise Up's listing in the Claude marketplace, Fundraise Up for Organizations connects your AI assistant to your organization's fundraising data. The company says this lets you do three kinds of work in the chat: explore results, understand your donors and spot opportunities. It also addresses your routine directly, saying that all of this happens "without exporting spreadsheets or switching between dashboards." In place of the weekly download, you would put the director's question to the assistant that is connected to the data.